Priya, an integration lead at a logistics firm, is sizing a Zoom admin project. She wants to know what she can reach beyond account settings and usage dashboards before she estimates the work.

The Accounts reference file in the `rest-api` skill of the Zoom plugin for Claude answers this. The plugin lives at `partner-built/zoom-plugin` in Anthropic's `knowledge-work-plugins` repository. The file groups endpoints by tag, a label for a family of related operations. Besides the Accounts and Dashboards tags, it lists four smaller ones:

| Tag | Operations |
|---|---|
| Data Requests | 5 |
| Information Barriers | 5 |
| Roles | 8 |
| Survey Management | 4 |

All of them sit under the base URL `https://api.zoom.us/v2`. The file mirrors the official Zoom API Hub OpenAPI document and is meant for endpoint discovery and inventory. It advises checking each API Hub operation page for the exact scopes before implementation.